"Your practice profile learns" is the closing note that the cold-start-interview skill of Anthropic's legal-clinic plugin (claude-for-legal repository) has Claude give the professor. The practice profile is the clinic's configuration, and the note says it gets better with use. An output that feels off is usually a sign of a position to tune. Users can say "update my playbook to prefer X" or "change my escalation threshold to Y", and the relevant skill writes the change. According to the note, ten minutes of setup gives a working profile, and a month of use gives one that reads as though the professor wrote it.